# Claude models and refusal fallbacks in the Anthropic Python SDK, April to July 2026

Six Claude model identifiers gained support in the Anthropic Python SDK over roughly three months. `claude-opus-4-7` came first, in version 0.96.0 on 2026-04-16, and `claude-opus-4-8` followed in 0.105.0 on 2026-05-28. Version 0.108.0 brought two at once on 2026-06-09: `claude-mythos-5` and `claude-fable-5`. Support for `claude-sonnet-5` shipped in 0.114.0 on 2026-06-30, and `claude-opus-5` arrived in 0.120.0 on 2026-07-24.

Older models were flagged during the same period. Version 0.95.0 (2026-04-14) marked Claude Sonnet 4 and Claude Opus 4 as deprecated, two days before `claude-opus-4-7` support appeared. Claude Opus 4.1 received the same mark in 0.106.0 on 2026-06-05.

The release that introduced `claude-mythos-5` and `claude-fable-5` also introduced fallbacks on refusal, meaning fallback handling for a request that ends in a refusal. Version 0.108.0 delivered this in two forms. The first was support for server-side fallbacks. The second was a client-side fallbacks middleware, meant for API providers that do not support the server-side kind.

Two later releases refined the feature. From version 0.111.0 (2026-06-18), requests made through the refusal-fallback middleware were tagged with `fallback-refusal-middleware`. Version 0.120.0, the release that added `claude-opus-5`, touched both forms: it expanded the credit token types for client-side fallbacks and added a default option for server-side fallbacks.

A team that wants `claude-opus-5` support together with all three rounds of fallback work therefore needs version 0.120.0 or later.